**JSON, variant and struct access syntax by dialect**

The data-context-extractor skill's SQL dialect reference, in the data plugin of Anthropic's knowledge-work-plugins repository, lists how each dialect reaches a nested field. Snowflake uses colon notation on variant and JSON columns, and Databricks accepts the colon form or `GET_JSON_OBJECT()`. PostgreSQL/Redshift has one operator that returns text and another that returns JSON. Struct fields in BigQuery and Databricks use dot notation.

```
Snowflake:                     variant_col:field_name
Databricks (JSON):             json_col:field_name  or  GET_JSON_OBJECT()
MySQL:                         JSON_EXTRACT(col, '$.field')  or  col->>'$.field'
PostgreSQL/Redshift (text):    json_col->>'field_name'
PostgreSQL/Redshift (JSON):    json_col->'field_name'
BigQuery, Databricks (struct): struct_col.field_name
```